**Q: Hi! A tutorial has me making a "project" in Foundry, but I was told Claude needs a "resource." Am I on the wrong track?**

You're fine. In Microsoft Foundry, creating a Foundry project also creates a Foundry resource for you, so it is a valid way to get one. The other way is to create the resource directly by following Microsoft's instructions. The resource is the container that holds security and billing configuration and that your Claude deployments live in.

Whichever path you follow, pay attention to location. The resource has to be in an Azure region where the Claude model you intend to use is available, so check regional availability for that model before you create anything.